Halfway through a batch, a wine-auction catalog builder gets partial output. Claude's Python had been calling the app's lot-lookup tool for hundreds of bottles in one stretch, and the response looks structurally normal.

That pattern is programmatic tool calling, in which code inside the Claude API's code execution tool calls other tools in the request. It needs `code_execution_20260120` or later and is unavailable on Claude Haiku 4.5. Each Python cell in it has a wall-clock limit of 90 seconds.

A cell that exceeds the limit returns a normal code execution result with two signs: `return_code` is non-zero, and the output includes a `detection_timeout` status message. The catalog builder should inspect both when output looks short. Declaring `code_execution_20260521` also helps, because its tool description tells Claude about the limit so it can budget long-running cells.